Neither 0 nor 1.0 may stand in for a figure that could not be calculated on the claude-for-manufacturing plugin's dashboard trend. The chart gets a gap and the table gets a blank cell, with the label "not computed" and an explanation drawn from the record's `gaps` list, which names each missing, stale or partial input. That is how the pulse day record contract, covering the per-site daily history that `morning-plant-pulse` writes, tells a reader to treat a null metric such as `oee: null`.